`is_error` is the second item of the `(output, is_error)` pair returned by the local bash handler in Anthropic's orchestration mode example (Claude API, Python SDK, `claude-opus-5-6`). It reports failures in place of raising, and it is True in three cases:

- The command outlasts `BASH_TIMEOUT_SECONDS`, giving "command timed out after 60s".
- The exit code is nonzero, and the output is prefixed with "(exit code N)".
- The `command` input is absent, empty or not a string, giving "bash error: no command was provided."

Before a command runs, it is also logged to stderr as `[bash] <command>`.